Putting a user's screen in front of other participants with the Zoom Video SDK for Web takes three steps. First, the app asks the client for its media stream. Next, it supplies a canvas or video element on which the preview of the share will render. Finally, it hands that element to `startShareScreen` on the stream and awaits the result.

```javascript
// 1. media stream
const stream = client.getMediaStream();
// 2. preview element
const shareCanvas = document.getElementById('share-canvas');
// 3. start sharing
await stream.startShareScreen(shareCanvas);
```